**Does Claude get a fixed, hard-coded set of tools from the Spark plugin regardless of what's happening on my machine?**

No. According to the plugin's listing in the Claude marketplace, the Spark tools are discovered dynamically when Spark Desktop is running, so Claude always sees what is actually available. Spark Desktop is the Spark application the plugin connects to, on macOS or Windows, and it is also where the access level for each account is set. The listing names tools such as `emails`, `search` and `draft`, and discovery happens while Spark Desktop is running.